# Briefing for administrators: organization controls in Claude Code 2.1.259 and 2.1.260

Claude Code is Anthropic's agentic coding tool. Two consecutive releases changed how an organization's settings reach its users.

**Providing MCP servers.** Version 2.1.259 added a managed setting named `managedMcpServers`. With it, an organization can supply HTTP/SSE MCP (Model Context Protocol) servers to every user. Entries take the same shape as those in `.mcp.json`. An entry that names a command to run is skipped.

**A narrower allowlist.** Also in 2.1.259, `allowedMcpServers` came to govern only the servers that users add. This has a consequence at upgrade time: a literal `managed-mcp.json` server that the allowlist used to filter out now loads. To keep such a server off, use `deniedMcpServers`.

**The security approval dialog.** Since 2.1.260, a managed CLAUDE.md delivered through server-managed settings (the `claudeMd` key) no longer triggers the security approval dialog. Approval is still required for hooks, shell-command settings, sandbox settings and unsafe `env` settings.

**Claude in Chrome.** Version 2.1.260 made Claude in Chrome follow the organization's Claude in Chrome admin setting. When an admin turns it off, three things are unavailable in Claude Code: the `--chrome` flag, the `/chrome` command and the browser tools.

**Before upgrading to 2.1.259 or later,** compare the servers in `managed-mcp.json` with the `allowedMcpServers` list. Any server that was kept out only by the allowlist needs a `deniedMcpServers` entry if it should stay off.